A report from a second-layer worker can land directly in the main conversation when Claude Code runs through `claude -p` or the Agent SDK. In those two modes a subagent that spawns others holds on only for the ones in the foreground, and a background worker still running after its spawner ends reports to the main conversation. Interactive terminal sessions avoid this: the spawner stays until its background workers deliver, and you receive just the top-level summary. The workers in question are nested subagents, subagents started by another subagent.